Starting Monday, a contractor will script Claude's Slack configuration for a chain of fitness studios, and the project manager wants to know what to arrange beforehand.

The work uses the Claude Tag API, a beta for Claude Enterprise organizations only, which manages Claude Tag (Claude as a teammate in Slack). Two things must exist first:

1. **A Slack connection.** Claude Tag has to be set up with at least one Slack workspace or Enterprise Grid.
2. **An Enterprise Admin API key.** The organization's primary owner creates it. It needs the `read:claude_tag` scope, and also `write:claude_tag` if the script will make changes.

Because the contractor will store new settings, the request to the primary owner should name both scopes. The key belongs to the organization, so it shouldn't be shared or checked into source control.